**Does the browser use tool have a whole different set of top-level settings from computer use? I'd hate to learn two systems.**

There's little new to learn. The `browser_toolset_20260801` entry in a Messages API `tools` array takes `type` plus three other fields: `configs`, `cache_control` and `allowed_callers`. The browser use tool is a client toolset, an Anthropic-defined group of member tools whose calls your application runs, and the rules those three fields share with the computer use toolset are the general client toolset rules.

The browser-specific part is the defaults inside `configs`, such as which members start disabled. A minimal entry has no `name` and needs none of the three fields:

```json
{"type": "browser_toolset_20260801"}
```